**The "no background knowledge" exercise for Claude prompts**

The "no background knowledge" exercise is a way to get enough context into a prompt for Claude. The writer pretends to be handing the instructions to someone who knows nothing about what is being asked, and writes down what that person would need. A user requesting help with a project plan would then explain what the project is and what its goals are, as they would for a stranger.